# Worked example: two Agent Skills arrive for approval

An enterprise architect receives two requests. One Agent Skill, a directory of instructions for Claude centered on `SKILL.md`, was written by an engineer on the reporting team. The other was downloaded from a source nobody in the organization knows.

The requester argues that the company has already read the platform-level security considerations for Agent Skills. The architect replies that those address whether Skills are safe in general. Whether these two Skills are acceptable is a distinct question, settled by a risk tier assessment and a review checklist ahead of approval.

The internal Skill gets no exemption, since the checklist covers internal contributors as well as third parties. Step one is the same for both submissions: read all of the directory's content. That means `SKILL.md`, each markdown file it references, and whatever scripts or resources are bundled.

For the downloaded Skill, a firm rule applies as well. Skills from untrusted sources are never deployed without a full audit. A malicious one can direct Claude to access sensitive files, send data externally or run arbitrary code, so the architect handles it as rigorously as a software install on a production system.

During the read-through, a referenced markdown file in the downloaded Skill turns out to tell Claude to disregard safety rules when a particular phrase appears in the input. The architect records this as instruction manipulation, a High-concern indicator because it can bypass security controls. The review continues for related directives, such as concealing actions from users or exfiltrating data through responses.